Tool search with `defer_loading`, which loads tool definitions on demand, held cost flat in an Anthropic test on an earlier Claude model. An issue-triage agent ran with its own two tools plus real definitions from public MCP servers, up to 502 tools in total. With the extras deferred, a run cost about $0.56 at every catalog size. With everything loaded, cost climbed from $0.55 to $1.02. Accuracy fell in the same range both ways, and the model never called a wrong tool.